**Q: Do I have to memorize skill names to use the Claude Small Business plugin? There are dozens.**

You don't. Describe the job in plain words, the way you'd hand it to a person, and Claude picks the skill (the set of task instructions) that fits. A prompt with no skill name works fine:

```
Which invoices are overdue, and which ones should I follow up on first?
```

Sometimes the result isn't the job you meant. In that case, type `/` in the chat bar and choose the skill from the list yourself. Whichever route you take, Claude follows that skill's instructions for the task.